**Call queue policy scopes in Zoom Phone: what do I need for add, change and remove?**

Each action has its own verb on the same `call_queue_policy` name. According to the granular scopes reference in the partner-built Zoom plugin from anthropics/knowledge-work-plugins, the OAuth scopes are:

| Endpoint | Scope (plus `:admin` or `:master`) |
|---|---|
| Add a policy subsetting to a call queue | `phone:write:call_queue_policy` |
| Update a call queue's policy subsetting | `phone:update:call_queue_policy` |
| Delete a CQ policy setting | `phone:delete:call_queue_policy` |

The suffix is part of every listed scope, so the update endpoint, for example, appears with `phone:update:call_queue_policy:admin` and `phone:update:call_queue_policy:master`.